An explicit listing is what brings a beta Claude API feature within reach of the Business Associate Agreement (BAA). Without one, features in beta are generally not covered for protected health information (PHI). HIPAA readiness also leaves out flagged content and legal holds. The place to look for the listing is the feature eligibility table in Anthropic's documentation on API and data retention.